Claude Platform and Claude Enterprise both support all three key services for customer-managed encryption keys (CMEK), the feature that has Anthropic encrypt certain data at rest with a key the customer holds. An organization on either product can keep its key in AWS KMS, Google Cloud KMS, or Azure Key Vault, and each service has its own setup page. Claude Platform on AWS is handled separately, with AWS KMS and a setup page of its own.